**Asked by someone debugging a dashboard:** It flipped a contract review to "complete" when the session went idle, yet half the contracts were unread. Surely idle means that nothing is left to do?

**Answer:** Idle doesn't mean that in Claude Managed Agents (beta) when the agent uses workflow runs, the background executions of a program it wrote to coordinate other agents. A run that is paused no longer holds the session in `running`, so the session can report idle while the run is still open. Reaching the session's budget is one example: the session goes idle with stop reason `budget_reached`, and the run has not ended.

Have the dashboard look for that run's `workflow_run.status_ended` event. Until the run ends, the work is unfinished. After all runs end, wait for an idle with `end_turn` that your own request didn't cause.